A user setting up a Cardputer for the Code-with-Claude Makers kit is meant to begin with the slash command that clones the repo and runs full onboarding, `/maker-setup`, found at `commands/maker-setup.md`. Two skills sit beside it: `/m5-onboard` (in `skills/m5-onboard/`) and `/cardputer-buddy` (in `skills/cardputer-buddy/`). Either can be called by name, and Claude auto-triggers them when relevant. These three user-invocable pieces make up the cwc-makers plugin for Claude Code.